The `Outputs` of the CloudFormation template for a customer-held Amazon S3 bucket with Enterprise Frontier Safeguards (EFS) on Claude Platform number eleven. `BucketName` gives the bucket, `BucketRegion` the region of the bucket and key, and `KeyArn` the KMS key that encrypts the bucket. `TemplateVersion` is the file's version, with the value "2". Seven more outputs hold role ARNs: `IngestRoleArn`, `ReadRoleArn`, `MaintenanceRoleArn`, `MediaErasureRoleArn`, `VerifyRoleArn`, `TranscriptsRoleArn` and `ReviewRoleArn`.